**Odd one: after I tweak an old message, the same Claude Fable 5.2 conversation fails on the Messages API but goes through as a batch. Why the difference?**

Both APIs face the same problem and handle it differently by default. Claude Fable 5.2 uses preserved thinking, so its thinking blocks depend on the history before them staying unchanged. If your harness alters an earlier message, the system prompt, or the tools between requests, the thinking blocks positioned after the point of change become invalid.

The Messages API's default response is to reject the request. The Message Batches API's default is to drop the invalid blocks. Your batch succeeded, but it ran without the thinking that followed your edit.